**Who's allowed to set our org's default model in Claude Enterprise? Also, a colleague told me it gets replaced whenever Anthropic ships a new model, so we'd have to redo it each time.**

An Owner, a Primary Owner, or a custom role with the Identity & Access permission can set the organization default, which is the model that new conversations start on. Your colleague is describing the out-of-the-box behavior, where Claude Enterprise follows Anthropic's default and that default updates as models are released and retired. An organization default that you choose yourself behaves differently. It holds through model releases until you change it, so there is nothing to redo after a launch.